When the size of the native Zoom SDK is prohibitive, an app can avoid that cost by displaying a web-hosted meeting page instead. Android does this with one call:

```kotlin
webView.loadUrl("https://your-app.com/zoom-meeting")
```

On iOS, a `WKWebView` loads the same address:

```swift
let webView = WKWebView(frame: view.bounds)
webView.load(URLRequest(url: URL(string: "https://your-app.com/zoom-meeting")!))
```

The trade-offs are less native feature access, plus the work of setting up the WebView and hosting the page. The SDK Size Optimization guide in the Zoom plugin for Claude calls this alternative Web SDK in WebView.